When an application knows which skill it cares about and needs the record of one particular version of it, the Claude API answers with an HTTP GET. The skill's identifier goes after `/v1/skills/` and the version goes after `/versions/`, which gives `GET /v1/skills/{skill_id}/versions/{version}`. This operation is named Get Skill Version, and its response is a `SkillVersion` object describing that one version.